Nurses at an outpatient center keep signing in to the desktop app with personal accounts on work computers, and the IT lead, Grace, is tired of sending reminders. The center is on Claude Enterprise and is getting Cowork (local mode) ready for the HIPAA configuration.

The `forceLoginOrgUUID` key in the Claude Desktop policy restricts sign-in to one organization. The policy is installed by a device management tool, as a configuration profile on macOS or as registry values on Windows. The key's value is the organization ID, which an Owner can copy from claude.ai admin settings at claude.ai/admin-settings/organization. Once it is deployed, Claude Desktop switches members to the organization after they sign in. Anyone else sees "This account is not approved by your enterprise admin" and can only log out. An unreadable ID blocks everyone on that computer, so Grace checks the value before deploying.